**Briefing: Information Barriers and `meeting:master` in Zoom's Meeting Scopes**

*Subject.* This briefing covers the first five scopes in the Meeting category of Zoom's classic OAuth scopes, as listed in the classic-scopes reference of the Zoom plugin in anthropics/knowledge-work-plugins. A scope is a named permission with a list of associated APIs.

*Information barriers.* Four scopes for Information Barrier policies are filed under Meeting. The two read scopes, `information_barriers:read:admin` and `information_barriers:read:master`, cover listing policies and getting one policy by ID. The two write scopes, `information_barriers:write:admin` and `information_barriers:write:master`, cover creating, updating and removing policies.

*Purpose of `meeting:master`.* This scope is for viewing and managing a sub account's user meetings, and it combines read and write APIs in one list.

*Core meeting APIs.* An app with `meeting:master` can create, get, list, update and delete meetings. It can also update meeting status, list past meeting instances, use in-meeting controls, get a meeting's token, get the meeting invitation and create a meeting's invite links.

*Registrants, polls and surveys.* Registrants can be added, fetched, listed and deleted, their status can be updated, and batch registration is available. Registration questions can be listed and updated. Poll APIs cover create, get, list, update, delete and batch creation. Survey APIs cover get, update and delete.

*Livestreams and templates.* Three livestream APIs belong to the scope: Get livestream details, Update a livestream and Update livestream status. Two template APIs complete the list: List meeting templates and Create a meeting template from an existing meeting.